**Can I give my agent team a deadline and also tell it to hurry, in the same run?**

Not with `run_team` in the Claude Cookbook notebook "Multi-agent teams under latency pressure and budgets" (Python, published September 18, 2026). The function runs a lead agent and its helpers in exactly one of three arms: no clock with stock prompts, a clock line plus a time-matters sentence, or a clock line carrying a budget with no sentence.

```python
await run_team(question)                               # stock prompts, no clock
await run_team(question, latency_pressure=True)        # clock + sentence
await run_team(question, latency_budget_seconds=600)   # clock with budget
```

Passing both options raises a `ValueError`. A budget below 1 raises one too, because the value is in seconds. The notebook defaults to `claude-fable-5-1`, and the approach has not been fully tested on Claude Opus 5 and earlier models.